# Design note: how fresh each Claude Code status line value is

A Claude Code status line script prints a bar from the JSON that Claude Code sends it on stdin. The values in that JSON don't all refer to the same moment, which matters when a layout places them side by side.

**Context figures follow the last response.** The `context_window` object reflects the live context window from the most recent API response. Until a first response exists, `total_input_tokens` and `total_output_tokens` both read `0`.

**Spend figures run on two schedules.** For users behind a Claude apps gateway with spend limits, `rate_limits.spend_limit` carries `used_percentage` and `resets_at` with every response. The fields `used_usd`, `limit_usd` and `period` travel differently: Claude Code asks the gateway for them in a separate request, about every five minutes while you are sending requests. A dollar amount can therefore be around five minutes older than the percentage next to it, and a brief disagreement between them is expected. A progress bar should be drawn from `used_percentage`, with room for values above 100, which occur once you exceed the limit.

**Deadlines share one unit.** `spend_limit.resets_at` states when the limit's period resets. `prompt_cache.expires_at` states when the cached prefix leaves its time to live and goes cold, where that lifetime is given in `prompt_cache.ttl` as `"5m"` or `"1h"`. Both timestamps are Unix epoch seconds, so a single helper that subtracts the current time can produce either countdown. The helper must tolerate a missing cache deadline, since `expires_at` is `null` when the last response reported no cache tokens.

The `spend_limit` and `prompt_cache` objects both require Claude Code v2.1.251 or later, and the dollar fields require v2.1.284 or later on Claude Code and on the gateway.